**Same URL, one more parameter**

A developer adding server-kept conversations to existing Claude code might look for a separate route to call. There is no API to list, read or delete such a conversation. Both starting one and extending it happen on ordinary Messages API calls, and the value of one field tells the two apart:

```json
"thread": {"type": "create"}
```

```json
"thread": {"type": "continue", "previous_message_id": "<previous id>"}
```

This is the beta message threads feature, and its endpoint is `/v1/messages` with `thread`. These calls also need the beta header `message-threads-2026-08-12`.